`isFileTransferEnabled()` and `getFileTransferSetting()` are chat client methods in the Zoom Video SDK for Web. The first reports whether file transfer in chat is on. The second returns the file transfer settings, which include `maxFileSize`. The Zoom plugin's chat guide reads the settings only after the first call confirms that transfer is enabled.

```javascript
const isEnabled = chatClient.isFileTransferEnabled();

if (isEnabled) {
  const settings = chatClient.getFileTransferSetting();
  console.log('Max file size:', settings.maxFileSize);
}
```